The description of "AI as an Engineering Leadership Multiplier," a claude.com webinar dated Oct 8, 2026, begins from an observation about where attention usually goes. It says most conversations about AI in engineering focus on how the IC (individual contributor) role is changing, while the engineering leadership role is adapting as well. According to the description, leaders are now expected to absorb more context, make higher-quality decisions, stay hands-on, and create clarity across a growing surface area, with no more time than before.